A differentiation plan can be written in the discourse language and structures of Illustrative Mathematics or OpenSciEd, but only once the curriculum is confirmed. Confirmation comes either from an uploaded lesson that references the curriculum or from the teacher stating its name outright. This detection and confirmation rule sits in Step 0, the routing step, of `k12-lesson-differentiation`, one of four skills in Anthropic's GitHub repository anthropics/k12-teacher-skills.